A launch coordinator is holding a release date and needs a clear answer from the privacy review: ship, fix first, or stop. The last section of the default Privacy Impact Assessment (PIA) template in the pia-generation skill, part of Anthropic's privacy-legal plugin, gives one of four outcomes, followed by conditions and a sign-off:

```markdown
## 7. Recommendation

[APPROVED / APPROVED WITH CONDITIONS / CHANGES REQUIRED / NOT APPROVED]

**Conditions (if any):**
- [ ] [specific thing that has to happen before launch]

**Sign-off:** [name, date]
```

The checklist tells the coordinator exactly what must happen before launch, and the sign-off line shows who accepted the assessment and when. The skill itself does not approve the processing; a human signs the PIA, so she should look for a name and date on that line.